Priya, a freelance developer, has been hired to connect a dental chain's booking system to Zoom. She knows which API calls she needs but not which permission each call requires, and she would like Claude to help her look them up.

The Zoom plugin for Claude holds that lookup table. It lives at `partner-built/zoom-plugin` in Anthropic's `knowledge-work-plugins` GitHub repository, and its OAuth skill includes this reference file:

```
partner-built/zoom-plugin/skills/oauth/references/granular-scopes.md
```

The file maps Zoom API endpoints to their granular OAuth scopes, the permission strings tied to individual endpoints. Each table row pairs an endpoint name with its scope or scopes, grouped by product, such as Zoom Rooms or Zoom Scheduler. The file credits Zoom's developer documentation at `developers.zoom.us/docs/integrations/oauth-scopes-granular/` as the origin of its content, so Priya knows where the listings came from.